Sign-in prompts in a Claude Desktop SSH remote session on Windows behave in two ways with the OpenSSH client, which signs in at least twice per connection and again for each terminal. A password or key passphrase that the user types is repeated by Claude Desktop for that connection's other sign-ins. A one-time code, a push approval, or a security key touch is different: a host that requires one asks again at every sign-in.